**Refreshing measurements taken on Claude Fable 5**

Cost figures, latency numbers and effort choices gathered on Claude Fable 5 need refreshing once an application runs on Claude Fable 5.2. System prompts, skills and other instructions written for earlier models need checking too. For cost and latency, measure new baselines on `claude-fable-5-2`. For the `effort` parameter, which sets thinking depth, compare levels against your own evals by repeating the effort sweep.